**Function or method in the Anthropic Python SDK**

CLAUDE.md, the contributor guide in Anthropic's anthropic-sdk-python repository, says that a function with one primary object is a method. When a function has one clear primary argument and that argument is an instance of one of the SDK's classes, the function belongs on that class. Contributors write `tool.to_dict()` and not `tool_to_dict(tool)`. A companion rule covers shared helpers: a helper called only from classes that share a base becomes a private method on that base class.